Hours into a database migration, Priya suspects that her Claude Code conversation has grown too long for the model to hold. Her habit has been to guess from the length of the scrollback and then try to shrink the conversation, unsure afterwards whether the attempt succeeded.

Two commands gave clearer signals from Claude Code 2.1.216, released on July 20, 2026. That version made `/context` show an explicit warning when the conversation exceeds the context window, the amount of text the model can take in at once. It also made a failed `/compact`, the command that compacts the conversation, display as an error. Priya can type `/context` and look for the warning, then run `/compact` and know from an error whether the compaction failed.